**Q: I came across a session called "Maximizing Value from Claude Code." What is it, and what does it cover?**

It is an on-demand webinar from Anthropic, and its featured speaker is Lydia Hallie, a Member of Technical Staff at Anthropic. The session walks through where the tokens in a Claude Code session actually go. It covers three things: what decides the price of a token, what decides how many tokens you send, and the handful of habits and settings that separate an efficient session from a wasteful one. The listed topics are choosing a model and effort level, cutting the cost of long sessions, getting the most out of prompt caching, keeping context lean, and removing startup context that goes unused.